Before a seasonal sale, Lena, an administrator at a furniture retailer, wants one command she can paste into a runbook to see what limits her support bot's workspace has. Her company uses Claude Platform on AWS.

The List Workspace Rate Limits endpoint answers this, and the complete curl command for Claude Platform on AWS is:

```bash
curl https://aws-external-anthropic.$AWS_REGION.api.aws/v1/organizations/workspaces/$WORKSPACE_ID/rate_limits \
    -H 'anthropic-version: 2026-10-21' \
    --aws-sigv4 "aws:amz:$AWS_REGION:aws-external-anthropic" \
    --user "$AWS_ACCESS_KEY_ID:$AWS_SECRET_ACCESS_KEY" \
    -H "x-amz-security-token: $AWS_SESSION_TOKEN" \
    -H "anthropic-workspace-id: $ANTHROPIC_AWS_WORKSPACE_ID"
```

Six environment variables feed it: the region, the workspace ID for the path, the AWS access key ID, secret key and session token for SigV4 signing, and the ID for the `anthropic-workspace-id` header. As written, the call returns only groups and limiter types with a workspace-level override. To see values inherited from the organization as well, Lena sets the query parameter `include_inherited=true`.